**Which external key configs can be deleted**

An external key config in the Claude API (beta) that no live or archived workspace uses does nothing: it plays no part in encryption and may be removed. Creating a config is therefore not enough to put it on the encryption path, since a workspace has to use it. To tell the two states apart, read `attachment.type` on the `BetaExternalKey` object, where an inert config shows `unattached` and one used for encryption shows `attached`.